**Expiry counts from the send, and printing hides the secrets**

For a linked customer's renewed tokens, the starting point for expiry is the moment just before the refresh request went out, read with `int(time.time())`. Adding `expires_in` gives the access token's expiry in Unix seconds, and adding `refresh_token_expires_in` gives the refresh token's. Save both new tokens after a `200`. In Anthropic's Python sample for Linked billing, a beta Claude Platform OAuth feature, they go into a dataclass that omits them when printed, `ConnectionTokens`:

```python
refresh_token: str = field(repr=False)
access_token: str = field(repr=False)
expires_at: int  # Unix seconds
refresh_expires_at: int  # Unix seconds
```